**Admin here. Where are the org-wide settings for members using their own connectors with Claude in Slack, and do I have to repeat them per channel?**

Go to `claude.ai/admin-settings/claude-tag`, find **Claude's access**, and open the **Personal connectors** tab. "Personal connectors" is Claude Tag's name for the tools members add to their own claude.ai accounts, like email or a calendar, which Claude can use for that member's requests in a Slack channel. You configure the tab once: its settings cover every workspace and every channel in the organization. Admins on both Team and Enterprise plans use this tab to manage which results Claude holds for review before posting.